**Q: We call Claude through Amazon Bedrock in one product and Claude Models on Google Cloud (Google managed) in another. Should I expect an Anthropic invoice for either one?**

No. Both are partner-operated cloud platforms, which means the cloud provider invoices you for the usage. To check those invoices against official Claude prices, go to each provider's pricing page:

- Amazon Bedrock: aws.amazon.com/bedrock/pricing/
- Claude Models on Google Cloud (Google managed): cloud.google.com/vertex-ai/generative-ai/pricing#claude-models

Confirm the "Google managed" label before using the second link. Claude Models on Google Cloud (Anthropic managed) is a different offering, operated by Anthropic and billed through a marketplace.